**What `$.model.fork` sends**

`$.model.fork` is a method of the Claude Code mods API, the `$` object that a mod's hooks receive first. It runs on the session's model and uses the session's system prompt. The messages are the conversation so far, followed by the mod's `prompt` as a user message. CLAUDE.md and other project context are included just as they were in the conversation's last request. Claude's tools also appear in the request, but the model can't call them.

```javascript
await $.model.fork({ prompt })
```